An agent that reconciles invoices needs a nudge that applies to the current turn only, such as "the ledger closes at five today." Its developer knows that deleting yesterday's nudge from the history would break preserved thinking, because the Claude API verifies that nothing before a replayed `thinking` block has changed.

A turn-scoped system message solves this without editing. It is a `role: "system"` message carrying `clear_at: "next_user_message"`, a beta form. Append it after the tool results, and leave every earlier copy where it was sent, so the history only ever grows.

Without the beta, the developer puts the nudge in a text block after the `tool_result` blocks and leaves that block in place on all later requests. One model-specific caution applies: on Claude Sonnet 5.5, neither form should be sent after every tool result.